**Variants with nothing nested inside**

Two of the seven variants on an effective spend limit row have no nested attributes in the schema of Anthropic's Terraform provider. Whereas a variant such as `workspace` lists `workspace_id`, these two list no ID or other string, whether they appear under `items.scope` or under `items.source`. In the `anthropic_beta_effective_spend_limits` data source, the empty pair is `organization` and `usage_tier`.

```text
variant         attributes listed (scope and source)
workspace       workspace_id
organization    (none)
usage_tier      (none)
```